**Code review: report generator using Skills on the Claude API (Python SDK)**

The change under review adds the Anthropic-managed `pptx` Skill, a pre-built package of instructions and code for PowerPoint files. Comments are checked against the Claude Cookbook Skills tutorial of October 14, 2025.

**Comment 1 (blocking): wrong method.** The patch passes `container` to `client.messages.create()`. That parameter, which holds the list of skills, is offered only by the beta API. Switch to `client.beta.messages.create()`.

**Comment 2: beta flags.** The patch turns on beta features through `extra_headers`. Move them into the `betas` parameter. Three values belong there: `skills-2025-10-02` switches on Skills, `code-execution-2025-08-25` switches on code execution, and `files-api-2025-04-14` is needed to download the finished deck.

**Comment 3 (blocking): missing tool.** The request has no `tools` list. Any request that uses Skills has to declare the code execution tool.

With those three fixes applied, the call reads:

```python
response = client.beta.messages.create(
    model="claude-sonnet-4-6",
    max_tokens=4096,
    container={"skills": [{"type": "anthropic", "skill_id": "pptx", "version": "latest"}]},
    tools=[{"type": "code_execution_20250825", "name": "code_execution"}],
    messages=[{"role": "user", "content": prompt}],
    betas=["code-execution-2025-08-25", "files-api-2025-04-14", "skills-2025-10-02"],
)
```

**Comment 4 (discuss before release): version.** `"latest"` is the recommended setting for Anthropic-managed skills, and Anthropic updates those skills automatically. This service is going to production, though, where pinning a specific version is the advice for stability. Keep `"latest"` during development and pin before launch. If the team later adds a custom skill of its own, such as brand guidelines, expect its versions to be epoch timestamps.